**Q: Stuck on Claude Code v2.1.320. The backdrop examples I've seen for mods use `scene` and `overrideColorScheme`. What changes for my version?**

Those names belong to v2.1.323 and later. `$.theme.set` itself requires v2.1.319 or later, so you can use it to put a backdrop behind the conversation in the Desktop app's Code tab, with two edits. Write `id` in place of `scene`, and move `overrideColorScheme` into `backdrop` under the name `colorScheme`:

```javascript
// v2.1.323 or later
await $.theme.set({ backdrop: { scene: 'night-sky' }, overrideColorScheme: 'dark' })

// Before v2.1.323
await $.theme.set({ backdrop: { id: 'night-sky', colorScheme: 'dark' } })
```

The rename applies to `e.props` too. In your `ui.render` hook for the `Backdrop` component, compare `e.props.id` rather than `e.props.scene`.